**"It's only a copy, so what could it hurt?"**

*My thinking: the `_restored` database from a backup test is isolated from production, so pointing a spare Managed Agents server at it is harmless. We self-host. Am I missing something?*

Yes. The database is separate, but a server started on it reaches outside that database. With self-hosted Claude Managed Agents, such a server would:

- run the turns that were unfinished in the backup again,
- call your inference provider and your MCP servers,
- possibly delete your stored files, if you use the Files API.

So don't start one. The test needs no server: load the backup into the second database, confirm that no error appears, and drop the database.